**Admin API key operations in the Anthropic Python SDK**

Admin API keys became readable, updatable and deletable through the Anthropic Python SDK in version 2.21.0 (2026-12-14). That release also added listing Admin API keys, filtering the API key list by type and principal, and a `key_type` field. Deletion did not last: version 2.24.0 (2026-12-21) removed the endpoint that deletes Admin API keys, a week after it was added.